Default environment and default model are two @Claude configuration fields that each resolve first-non-empty, according to the `config-guide` skill of Anthropic's claude-tag-troubleshoot plugin. The chain runs from the channel agent scope to the workspace agent scope to the org-level agent; the two agent scopes are overlays bound to a Slack channel or a Slack workspace. For each field, the first level on that chain with a value set supplies it.